**The prefix rule, and the one-line way to use it**

Prompt caching in the Claude API lets repeated requests reuse their shared beginning, called the prefix. The comparison is exact. If a single byte differs at any position in the prefix, everything after that position is invalidated.

Three design habits follow from this rule. The system prompt is frozen, so that its text is identical on every call; a `Date.now()` value or a UUID inside it breaks the match silently. Tools are sent in a deterministic order, because a reshuffled list is a different sequence of bytes. Volatile content, the parts that change from request to request, is placed deliberately, since a change early in the request discards more than a change late in it.

With the request built this way, the recommended method for turning caching on is automatic caching. One top-level parameter, `cache_control: { type: "ephemeral" }`, is added to `client.messages.create`, and the last cacheable block in the request is cached without the developer marking it. In the TypeScript SDK, `@anthropic-ai/sdk`:

```typescript
import Anthropic from "@anthropic-ai/sdk";

const client = new Anthropic();

const response = await client.messages.create({
  model: "claude-opus-5-6",
  max_tokens: 16000,
  cache_control: { type: "ephemeral" },
  system: "You are an expert on this large document...",
  messages: [{ role: "user", content: "Summarize the key points" }],
});
```

Here `cache_control` is a sibling of `model`, `max_tokens`, `system` and `messages`. Because it is attached to the request and not to a block, `system` stays an ordinary string.

The result can be checked in `response.usage.cache_read_input_tokens`, which counts tokens served from the cache. A value of zero across repeated requests that were meant to share a prefix indicates that something in that prefix is changing.